Late on a support shift, Wanjiru, a site reliability engineer at a ticketing startup, was tracing a misbehaving Java service that calls Claude. She found the client's log output less helpful than she wanted and wondered whether a newer library release had touched that area. The service's build file pinned anthropic-java-aws, a module of the Anthropic Java SDK, at version 0.2.0.

A later release did address logging. Version 0.3.0 of anthropic-java-aws, released on 2026-05-11, improved client logging, and the same release added an AWS client for Claude Platform on AWS. Her pinned 0.2.0 dates from 2026-04-09 and came before that change. Wanjiru's practical step is to raise the module to 0.3.0 in a test environment, rerun the troublesome calls, and compare the new log output with what she had been seeing.